An available credit balance or an active billing method on the Anthropic organization is a prerequisite for calling Claude from an app through Apple's Foundation Models framework. The charges land on your Anthropic account and follow standard API pricing. That billing arrangement applies to usage through the Swift package Claude for Foundation Models, which is in beta.